A support workflow may need the tickets tied to a contact, metrics about tickets, a way to mark a ticket as read, or the history of a ticket. Four MCP tools are named for these jobs, in the same order: `getTicketsByContact`, `getTicketsMetrics`, `markTicketAsRead` and `getTicketHistory`. They come with the Zoho Desk plugin in the Claude marketplace.